Which setting stops the wait when a remote telescope never returns its image? The developer of an astronomy club's assistant has looked for one in the request body.

For async tools on the Claude Messages API, where a slow call is answered with `"status": "running"` and finished later, the API measures no timeout. After Claude ends its turn, the application sets its own limit on the wait. The limit should be longer than the slowest tool takes, so if image stacking can need 25 minutes, it belongs above 25.

When the limit passes, the application ends the calls. Each gets a `failed` result whose `content` starts with the job ID, adds any unsent output, and ends with `This tool call was stopped before it finished. Its outcome is unknown.` That result only informs Claude, so the application's code has to stop the job itself.